For audits run from code, the Compliance API reads the activity records of a Claude organization. In Claude Enterprise, the kind of organization used for Claude apps such as claude.ai, it also reads chats and files. A Claude Console organization, used for building with the Claude API, gets activity records through it, using a Console Admin API key created after the Compliance API was turned on. Where a parent organization holds linked organizations, the Compliance API is switched on once for the parent and then applies to every linked organization.